If signing in to Microsoft 365 from Claude fails, the browser is one place to look. You can either switch to another browser, or clear the cookies and cache and repeat the sign-in. These two options belong to the authentication checks for Claude's Microsoft 365 connector, which also cover the account type you selected and a possible Conditional Access policy blocking the connection.